**Account Tools and Market Tools Compared: The Coinbase Connector's 14 Tools**

The marketplace listing for the Coinbase connector for Claude names 14 tools, the separate operations that the connector offers inside Claude. Sorting them by name shows how they divide between a user's account and the market.

| Group | Count | Tools |
|---|---|---|
| Products and market data | 6 | `coinbase_products_list`, `coinbase_products_get`, `coinbase_products_ticker`, `coinbase_products_candles`, `coinbase_products_book`, `coinbase_products_best_bid_ask` |
| Orders | 3 | `coinbase_orders_list`, `coinbase_orders_get`, `coinbase_orders_fills` |
| Portfolios | 2 | `coinbase_portfolios_list`, `coinbase_portfolios_get` |
| Standalone tools | 3 | `coinbase_balance`, `coinbase_fees`, `coinbase_agent_controls_get` |

Products form the largest group, with six tools, which is twice the number for orders and three times the number for portfolios.

A naming pattern runs through the three families. Orders, portfolios and products each have one tool ending in `_list` and one ending in `_get`. The families differ in what they add to that pair. The portfolio family adds nothing and consists of `coinbase_portfolios_list` and `coinbase_portfolios_get` alone. The order family gains a third member, `coinbase_orders_fills`. The product family adds four, whose names end in `_ticker`, `_candles`, `_book` and `_best_bid_ask`.

The remaining three tools share no family prefix beyond `coinbase_`. Two of them, `coinbase_balance` and `coinbase_fees`, have no verb suffix, while `coinbase_agent_controls_get` ends in `_get` and has no `_list` counterpart among the 14.